**Seeing which model wrote each message, and turning off spinner tips**

Finding out which model produced a given assistant message in Claude Code became possible when transcript mode started displaying it per message. Users who did not want spinner tips received a setting to disable them, `spinnerTipsEnabled`, and authors of SessionEnd hooks received `systemMessage` support. All three changes shipped in Claude Code 1.0.112.